**Q: I've used a few MCP servers before. Which tools does Firefox Control expose, by exact name?**

Firefox Control, the Claude marketplace's MCP (Model Context Protocol) server for Mozilla Firefox, provides eight tools:

- `open-browser-tab`
- `close-browser-tabs`
- `get-list-of-open-tabs`
- `get-recent-browser-history`
- `get-tab-web-content`
- `reorder-browser-tabs`
- `group-browser-tabs`
- `find-highlight-in-browser-tab`

Going by their names, five deal with managing tabs: opening, closing, listing, reordering and grouping them. The remaining three cover recent browsing history, a tab's web content, and finding and highlighting within a tab. Access to webpage content is conditional, since Firefox Control requires explicit user consent for each domain, granted through browser-side permissions, before any such content is accessed.